Whether Claude named a target device in a call to Claude Desktop's iOS Simulator tools shows as `"true"` or `"false"` in `sdk_host.device_specified`. Which device the call targeted is recorded separately, for instance as an uppercase UDID (a simulator's unique device identifier), with a kind such as `"udid"` in `sdk_host.device_id_kind`. Expect no identifier on certain actions like `build`, or when Claude Desktop couldn't find a device. The identifier's key is `sdk_host.device_id`, on Claude Code's OpenTelemetry event `claude_code.host.mobile_simulator.action`, which requires v2.1.213 or later.